To get bid instructions or a process letter drafted with Anthropic's Investment Banking plugin, a user runs the `/process-letter` command. The plugin is published in the GitHub repository anthropics/financial-services. Running the command gives Claude this instruction: "Load the `process-letter` skill and draft process correspondence." The command and the skill that it loads share a name, and the plugin's README describes both as covering "Bid instructions and process correspondence."